Three iterations is the limit that applies when a Claude Managed Agents outcome is defined without one, and 20 is the highest value allowed. An outcome is a deliverable that the harness grades against your rubric while the agent revises. To change the limit, set `max_iterations` on the `user.define_outcome` event. Below is such an event as passed to `client.beta.sessions.events.send` in the TypeScript SDK's beta namespace.

```typescript
{
  type: "user.define_outcome",
  description: "Write a competitor-pricing report as report.md",
  rubric: { type: "text", content: "- Every claim cites a source URL" },
  max_iterations: 20, // the maximum; 3 if omitted
}
```